`events/subscribe` is the webhook-mode request of the Model Context Protocol (MCP) Events extension, specified in SEP-3415 (created 2026-10-05, for protocol revision `2026-07-28` and later). With it, the client registers a callback URL, and the server then POSTs each event to that URL when it happens. The mode was designed for remote servers where holding a long-lived connection is impractical. Such subscriptions carry a negotiated TTL and need refreshing unless granted no expiry.